A managing partner evaluating legal tooling asks a pointed question: while the assistant is working for one client, can it look into another client's folder? For the privacy-legal plugin in Anthropic's claude-for-legal repository, the answer depends on a flag in the practice-level CLAUDE.md, the file that stores the practice profile. The flag is `Cross-matter context:`, and its default is `off`.

The matter-workspace skill specifies that when the flag is `off`, a skill working in matter A "never reads" files in `matters/B/` for any other matter B. Each matter has its own folder under `matters/`, so the rule covers every other engagement. The skill describes this as "the confidentiality guarantee the setting exists to provide." To verify a given setup, the partner can open `~/.claude/plugins/config/claude-for-legal/privacy-legal/CLAUDE.md` and read the flag's value.